Reading a patent on an industrial door, a warehouse operator's defense counsel finds a claim element phrased as "means for locking" with no physical part named. She needs to know what it covers. Under the `/claim-chart` skill in Anthropic's claude-for-legal repository, every "means for [function]" or non-structural functional term is handled as means-plus-function under §112(f). The skill describes the scope as the structure disclosed in the specification plus equivalents.

Claude is accordingly told to cite the corresponding structure by column and line in the patent. For the door, that means pointing to where the specification describes whatever performs the locking.

If the specification fails to disclose structure, Claude is to flag the element:

`indefinite-112f`

This handling happens while Claude parses the claims, before mapping starts.